An on-call engineer at a game studio keeps a runbook, and Lena wants one command in it that anybody can paste at night to see the studio's latest agent runs. The studio reaches Claude through AWS. So far the runbook holds fragments copied from several chat messages.

The single call she needs is List Sessions (`GET /v1/sessions`), a beta Managed Agents endpoint of the Claude API. On Claude Platform on AWS the full curl command is:

```bash
curl https://aws-external-anthropic.$AWS_REGION.api.aws/v1/sessions \
    -H 'anthropic-version: 2026-10-21' \
    -H 'anthropic-beta: managed-agents-2026-04-01' \
    --aws-sigv4 "aws:amz:$AWS_REGION:aws-external-anthropic" \
    --user "$AWS_ACCESS_KEY_ID:$AWS_SECRET_ACCESS_KEY" \
    -H "x-amz-security-token: $AWS_SESSION_TOKEN" \
    -H "anthropic-workspace-id: $ANTHROPIC_AWS_WORKSPACE_ID"
```

Five environment variables feed it: `AWS_REGION`, `AWS_ACCESS_KEY_ID`, `AWS_SECRET_ACCESS_KEY`, `AWS_SESSION_TOKEN` and `ANTHROPIC_AWS_WORKSPACE_ID`. The `--aws-sigv4` and `--user` options sign the request with AWS SigV4. The response holds the sessions in `data`, newest first by default, and leaves out archived sessions unless `include_archived` is true.